Priya administers Slack for a logistics company. She had used up her 20 rules for governing Claude across channels and had started merging them to make room. She also hesitated to add Claude to the company news channel, where only admins can post, because she did not want a greeting appearing there.

Both concerns belong to Claude Tag, which covers Claude in Slack and its admin settings. The Claude Code 2.1.293 release (October 7, 2026) raised the limit on channel rules in Claude Tag admin settings from 20 to 50. The new limit applied to each workspace and to the organization-wide Slack page. The same release changed Claude in Slack to join announcement channels, where only admins can post, without posting its intro. Priya can split her merged rules again, up to 50, and add Claude to the news channel.